The Go SDK constant ending in `2025_04_04` is a deprecated way to enable Claude's MCP connector, the Messages API beta in which Anthropic connects to a remote MCP server so that Claude can call its tools. Go code should use the typed constant below, which corresponds to beta flag `mcp-client-2025-11-20`:

```go
anthropic.AnthropicBetaMCPClient2025_11_20
```